**Q: I believe one Linear × Claude Managed Agents bridge can serve several Linear workspaces if I configure it. True? And how would I move it to a different workspace?**

True. By default the bridge serves only the first workspace that installs it, but you can set `LINEAR_ALLOWED_ORG_IDS` to a comma-separated list of organization IDs. That setting either pins the workspace you want or lets the bridge serve more than one. To find the IDs, look at the server log, which records the organization ID on each install.

Handing the bridge to a different workspace is a separate step: delete `.linear-tokens.json` and install again.